An analyst at a sales team runs a long reporting script against Zoom. It works when she starts it after lunch, then begins failing partway through the afternoon although she changed nothing.

The OAuth 5-Minute Preflight Runbook in the partner-built Zoom plugin for Claude has a step on token lifecycle handling that fits the timing. According to the runbook, a Zoom access token expires after about 1 hour, so a script that keeps using its first token for longer will be holding an expired one.

The runbook says to store the latest refresh token after each refresh. It also covers the case where the refresh itself fails: that failure should be handled with a re-authorization fallback. The analyst changes her script to allow for the roughly one-hour lifetime, and adds a path back to authorization for any refresh that does not succeed.